**I thought Claude Code's sandbox could only allow or deny a folder outright. Isn't there a way to have it check with me first?**

There is, starting with Claude Code v2.1.354. The `sandbox.filesystem.ask` setting lists paths you want to approve before sandboxed commands use them. It can go in user, project, local or managed settings and is unset by default.

```json
{
  "sandbox": {
    "filesystem": {
      "ask": ["~/Notes"]
    }
  }
}
```

The timing may surprise you. The command is blocked first, and if its error message names the path, a permission prompt shows up after Claude has finished responding. Some cases, `claude -p` runs among them, block the path without showing any prompt.